Ravi, a platform engineer, found that the company proxy refused to tunnel to the host from which Claude Code loads artifact content. His network permits direct connections to that host, so he drafted a shortcut: put all of `.claudeusercontent.com` into `NO_PROXY`, the variable that lists hosts to reach without the proxy.

The idea is sound, but his entry is too wide. The value to add to `NO_PROXY` is:

```text
.frame.claudeusercontent.com
```

This covers the artifact host, `*.frame.claudeusercontent.com`, and it works only if the network lets Claude Code reach that host directly. The broader `.claudeusercontent.com` would also send `bridge.claudeusercontent.com` around the proxy, and organizations that use IP allowlisting need that host to stay on the proxy. Ravi replaced his draft with the narrow entry.